No order is placed and no payment is taken until the user confirms and pays on the checkout page themselves. That checkout is on merchmaker.ai, where payment is described as happening securely, and it never takes place inside the chat. These are the terms given in the Claude marketplace listing for Merch Maker, the plugin that designs custom merch with users but does not order or charge on its own.